Diego's collector takes only cumulative metrics. He set one variable in a Claude apps gateway policy, and terminal usage now arrives, but his designers' Cowork sessions still send delta metrics.

`OTEL_EXPORTER_OTLP_METRICS_TEMPORALITY_PREFERENCE` must be set to `cumulative` where each kind of session reads it:

* **Terminal sessions**: the `env` block under a policy's `cli` or `code` key.
* **Code tab sessions under a `code` policy**: the policy's `env` block, once the conditions for `code` settings to apply are met.
* **Cowork sessions running on the user's machine**: the `env` block of that machine's client-side managed settings.
* **Code tab sessions under a `cli` policy**: the `env` block of the client-side managed settings on the machine running the session. Over SSH, that's the remote host.

Diego updates the designers' machines and sets `parentSettingsBehavior: "merge"` in each one's highest-priority source, so sessions keep the policy Claude Desktop passes down.